**Questions and Answers: Workload and Cost Results in "Building AI agents for startups"**

These answers give the figures that Anthropic reported in its article of November 3, 2025.

**Did any example come from a large firm?**
Yes. Armanino, among the largest accounting firms in the US, deployed Claude in Amazon Bedrock. It spent 65% less time on manual writing tasks and needed 60% fewer follow-up clarifications.

**Which example showed a smaller team handling the same volume?**
Legal Soft did. Using the Claude-powered technical interview platform from Micro1, it reduced its interviewing team from 33 people to 12 and still completed 10,000 candidate screenings each month. Recruitment savings exceeded $400,000 a year, and margins on EBITDA (earnings before interest, taxes, depreciation and amortization) improved by 30%.

**Which example showed output rising sharply?**
Inscribe saw a 70x increase in review output for its financial institution customers. Its AI Risk Agents, powered by Claude, automate document verification, fraud detection and risk analysis while maintaining strict data privacy standards. A fraud review cycle that took 30 minutes came down to 90 seconds.

**Was automation reported alongside a quality measure?**
Brex is the article's case for this. It automated 75% of transactions, and its compliance rate reached 94% where the industry standard was 70%. The article put savings for Brex customers at $56.5M annually.